`kind` is the attachment field that the claude-api skill's full eval viewer (`build-report.mjs`) reads to choose a display method. Values `image` and `svg` are drawn inline. An `html` attachment loads in a sandboxed scrollable iframe, and a `pdf` opens in the browser's native viewer. Both `json` and `text` are placed in a `<pre>`. Anything else, meaning `file` artifacts such as docx or pptx, becomes a download chip. Every attachment has a Hide/Show toggle. None of this rendering exists in the lite report.